A developer who wants shallower or deeper reasoning from `claude-fable-5-2` (Claude Fable 5.2) or `claude-mythos-5-2` (Claude Mythos 5.2) can't get it with a token count or an off switch. Sending `thinking: {type: "enabled", budget_tokens: N}` ends in a 400 error, and so does `thinking: {type: "disabled"}`, because adaptive thinking, where the model judges when and how much to think, is permanently active. The control that does work has five supported levels and starts at `high` when left unset, as on Claude Fable 5.1. That control is the effort parameter.